A sublease agreement summary produced with Claude can be directed at six example categories of detail: parties, property, term and rent, responsibilities, consent and notices, and special provisions. Written as a Python list, with each category's sub-items in parentheses, the set looks like this:

```python
details_to_extract = [
    "Parties involved (sublessor, sublessee, and original lessor)",
    "Property details (address, description, and permitted use)",
    "Term and rent (start date, end date, monthly rent, and security deposit)",
    "Responsibilities (utilities, maintenance, and repairs)",
    "Consent and notices (landlord's consent, and notice requirements)",
    "Special provisions (furniture, parking, and subletting restrictions)",
]
```

These are key points a developer might want, offered as an example.